"Claude Fable 5.2 and Claude Mythos 5.2 migration guide" is the full title of the Claude Platform document that serves two upgrade targets at once. Developers leaving a previous Claude version for Claude Mythos 5.2 read it, and so do those heading for Claude Fable 5.2. It is the only one of Anthropic's four migration guides whose title names more than one model.